Priya finishes a week on call for a payments platform and still has to tell the next engineer what happened. Her notes are scattered: some pages she acknowledged at night, a few complaints that customer support forwarded, and several releases that went out midweek. By Monday morning she is too tired to assemble them, so the next person often starts with no context.

Claude Cowork can write this on-call handoff brief for her. The brief summarizes the shift across three areas: pages, customer-support escalations and production deploys. Claude Academy lists it as an Engineering use case that takes about 10 minutes. Priya gives Cowork a prompt naming those three sources, and the brief is written before she logs off, so the incoming engineer does not start the shift blind.